The effort parameter on Claude Platform, which governs token spending, has five levels: `low`, `medium`, `high`, `xhigh` and `max`. Of the first three, `low` is the most efficient and suits simpler tasks that need top speed and minimal cost, such as subagents. `medium` saves a moderate number of tokens for agentic tasks balancing speed, cost and performance. `high` uses as many tokens as excellent results require, for complex reasoning, difficult coding and agentic tasks. Model-specific recommendations take priority over this general guide.